**We have two Anthropic orgs, one for staff and one for production. I assume our internal org ID goes in the customer's EFS key setup, copied with the `org_` part?**

Both assumptions are wrong. When a customer creates their own encryption key for Enterprise Frontier Safeguards (EFS) on Claude Platform, the organization ID that ties the key to you belongs to the organization that carries your customers' traffic. Your internal organization is not the one to use.

To find the value, open the organization settings page in the Claude Console (`https://platform.claude.com/settings/organization`) and take the UUID only, leaving off the `org_` prefix. That bare UUID is what replaces `<ORGANIZATION_UUID>` everywhere in the key instructions you send to the customer.